Restoring a backup takes twenty minutes or so, and a database administration assistant keeps receiving `restore_backup` calls from scripts that Claude writes. The developer would like to acknowledge each restore immediately and report back when it ends.

That pattern is async tools on the Claude Messages API: a `tool_result` with `status: "running"` now, and a second result for the same call later. It isn't available for programmatic tool calling, where Claude's code makes the call, needs a final result, and waits about 4 minutes.

The tool's `allowed_callers` field settles who may call it. To keep Claude's code away from the slow tool, the developer sets this in the `restore_backup` definition:

```json
"allowed_callers": ["direct"]
```

Leaving the field out works too. Claude then calls the tool directly, and a direct call can be async, provided that the wait tool is declared in `tools`.